**Q: At the end of an agent run I ask Claude for a plain-text wrap-up and send no `tools` that time. Worked for me before; is it still the way?**

On models with preserved thinking, such as Claude Fable 5.2 or Claude Sonnet 5.5, don't strip the tools. Removing non-deferred tools from `tools` invalidates the thinking already in the conversation, so the request fails the prefix check and can come back as a 400 error.

Send `tools` exactly as on the previous requests and set `tool_choice` on the wrap-up request:

```json
{
  "tool_choice": {"type": "none"}
}
```

That setting turns tools off for that one Claude API request, while the tool definitions ahead of Claude's earlier thinking stay unchanged.